**Bounding what a Claude Code dynamic workflow spends**

To hold down the spending of a dynamic workflow in Claude Code, ask Claude to aim for fewer than 5 agents. Users signed in on a Pro plan with Claude Code v2.1.271 or later get that `"small"` target by default, while everyone else starts at `"medium"`, which asks for fewer than 10. Nothing enforces the number, because Claude receives it only as a guideline. The key to set is `workflowSizeGuideline`.

```json
{
  "workflowSizeGuideline": "small"
}
```